Set RBAC Group Claude Code Managed Settings is a POST endpoint in the beta Claude API. It creates or replaces the Claude Code managed settings of one RBAC (role-based access control) Group, which is chosen through the `{rbac_group_id}` path segment:

```
POST /v1/organizations/claude_code/managed_settings/rbac_groups/{rbac_group_id}
```

Creation and replacement both go through this one endpoint.